**Q: My understanding was that the 30-day retention rule is only for Anthropic's own API, and going through a cloud avoids it. True for Claude Opus 5.6?**

No. Claude Opus 5.6 is a Covered Model, and the 30-day retention requirement for Covered Models applies wherever they're offered. If you use Claude Opus 5.6 through a cloud provider, use it with 30-day retention unless Anthropic has confirmed that you're eligible for zero data retention there.

Ask your account team whether you can use the model on that cloud with zero data retention. On Amazon Bedrock, AWS can also confirm your eligibility. Retained data on Amazon Bedrock and Google Cloud's Agent Platform stays within the cloud provider's environment.